Ingrid is turning a one-question travel helper into an assistant that plans a trip over many exchanges. It runs on the Messages API with Claude Opus 5.5, and she needs to decide what her code should resend on each turn.

In a multi-turn conversation, API users send four things back with every exchange: the system prompt, the tools, the earlier messages, and the thinking blocks. Thinking blocks are encrypted records of the reasoning Claude produced before its earlier answers. Together, these give Claude full conversational context.

Ingrid should also resend that context unmodified. Under preserved thinking, the API returns an error if the system prompt, tools, or messages preceding a prior thinking block have changed. On Claude Opus 5.5 this applies to API accounts created on or after August 31, 2026 (00:00 UTC).